**Q: I'm planning an update of our Claude Code self-hosted runners past v2.1.345, and I worry about losing changes a session hasn't pushed. What do I need to set up beforehand?**

Two things apply before you update runners to v2.1.345 or later. First, save unsaved work in your `post-session` hook, one of the runner's hooks, and make it do so for every exit reason, not only the ones you usually see. Second, if your runners use the `--push-outcome-on-release` flag, give each session a new disk.

Try both on one updated runner in a test environment, and check that a session can commit, push, and resume before you update the others. Self-hosted environments for Claude Code are in public beta on Team and Enterprise plans.